The as-tool example run in anthropics/single-agent-loop-kit made only one change, and it came out of worklist order. Calling the `diagnostics` subagent as a tool happened before any fold, so the router, the support-desk example's main agent, was still a router. Its prompt forbids answering the customer. The session therefore added one sentence so that the router could ask for a serial number. The run's README lists this among its limits.